**Q: Could someone show a C# skeleton for managing tool turns by hand that still finishes cleanly?**

In the C# SDK's beta tool runner, `client.Beta.Messages.ToolRunner(...)` takes the request parameters, then the tools, then `maxIterations`. Consume it with `await foreach`.

```csharp
var runner = client.Beta.Messages.ToolRunner(
    new MessageCreateParams
    {
        Model = Model.ClaudeOpus5_6,
        MaxTokens = 1024,
        Messages = [new BetaUserMessageParam { Content = "How windy is Chicago?" }],
    },
    [getWeatherTool],
    maxIterations: 10
);

await foreach (var message in runner)
{
    var toolUseBlock = message
        .Content.Select(block => block.TryPickToolUse(out var toolUse) ? toolUse : null)
        .FirstOrDefault(toolUse => toolUse is not null);

    if (message.StopReason != "tool_use" || toolUseBlock is null)
    {
        continue;
    }
    // Run the tool, then push the assistant turn and the result.
}
```

The `continue` leaves state untouched when the stop reason isn't `tool_use` or `TryPickToolUse` finds no tool use block, which lets the loop exit normally.